Database schema updates, features that need company-specific boilerplate, and common vulnerability patches can each get a custom slash command in Claude Code. Anthropic suggests `/migrate-db` for the schema updates, `/add-feature` for the boilerplate and `/fix-security` for the patches. These are examples of commands that a rollout's pilot developers would write themselves to fit their organization's codebase and standards. They appear in the list of pilot group tasks in Anthropic's guide "Scaling agentic coding across your organization."